Output generated more than 30% faster, and costs up to 30% lower for most work, with no change in the per-token price: Anthropic makes these claims when comparing its newer Sonnet model with Sonnet 5. The newer model is Claude Sonnet 5.5, which Anthropic calls a clear upgrade over its predecessor. The two percentages are qualified differently, since the speed gain is stated as "more than" 30% while the saving is stated as "up to" 30%.